Version one of a museum network's records tool will only display claude.ai chats and uploads. Version two will add a Remove button. The developer wants to request the narrowest permissions for each release.

The Compliance API separates these permissions into two scopes on a Compliance Access Key, which is the key type created in claude.ai. Retrieving chats, files, projects and project attachments requires `read:compliance_user_data`, so that scope alone covers version one. The delete endpoints require `delete:compliance_user_data` in addition to the read scope, so version two needs both. The delete scope is needed for nothing other than the delete endpoints.

One check comes before any of this work: the endpoints are available only to Claude Enterprise organizations, so the developer should confirm that the museum network is one.